`/kb-article` is a slash command in Anthropic's Customer Support plugin that drafts a knowledge base (KB) article from a resolved issue, with the aim of reducing future ticket volume. The plugin's README illustrates it as follows:

```
/kb-article How to configure webhook notifications —
     just resolved this for the third customer this month
```

The result in that example is a structured how-to article with prerequisites, step-by-step instructions, verification steps and common issues, optimized for search.